**Q: Just finished walking Claude Cowork through my weekly status workflow and it came out great. Must I hand-write a file to make it reusable?**

You don't need to write it by hand, because you can create a skill with Claude in a prompt. A skill is an instruction file that lets Claude complete a specific task in a repeatable way. The method is to run through the workflow as you normally would, then ask Claude at the end of the work to make it into a skill. You're at that point now. The built-in skill-creator captures the steps, the templates and the source locations from the work, so the next run of your status workflow takes one prompt.